**OAuth sign-in for connectors in Claude for M365**

The OAuth 2.0 authorization-code grant with PKCE is the flow that the Claude for M365 Office add-ins use to sign users in to connectors on a third-party platform (Amazon Bedrock, Google Cloud Vertex AI, Microsoft Foundry, or an LLM gateway). A connector is a remote MCP server. The add-in runs the grant from the browser for every server that offers a "Connect" button, whether IT listed that server in the `mcp_servers` configuration key or in the Enterprise Admin Console.